One Microsoft Foundry subscription carries every request from a supply-catalog assistant used by school districts. The developer expects to sign the agreement on Monday, find no-retention handling live by Tuesday, and have it affect only a handful of districts.

Both expectations need checking. On Microsoft Foundry, Amazon Bedrock and Claude Models on Google Cloud (Google managed), zero data retention (ZDR) can cover the whole subscription, account or project. A subscription shared by all districts could therefore be covered in full, although ZDR may be offered only to eligible business customers on the models that the terms cover.

Timing also depends on Anthropic. On any cloud platform, the company contacts its Anthropic account team before accepting the ZDR terms, because the team might need to set up access. Until the account team confirms that ZDR is on, the developer should not assume that it is.